**Claude's pixel coordinates and the image they refer to**

Pixel coordinates from Claude describe positions in the image Claude actually saw. If an upload exceeded the model's limits (2576 pixels or 4784 visual tokens on claude-fable-5, for example), it was scaled down automatically first, so the coordinates belong to that smaller version and not to your file. The fix is to resize the image yourself before uploading. The copy you hold is then exactly the one Claude sees, and every coordinate maps 1:1.